An `oid` match in an Anthropic federation rule names the object ID of one Azure managed identity, and a tight match restricts which identities can exchange a Microsoft Entra token for a Claude API access token. It is relevant to leaks because managed identities require the federation issuer to accept lifetimes of `86400` seconds, and each increase in accepted lifetime extends the period in which a leaked token can be traded in. Should a token leak anyway, disable the federation rule.